A part-time bookkeeper asks Claude for her firm's client list and gets back fewer names than she knows the firm serves. A partner asking the same question at the next desk sees many more. She suspects that something is broken.

The difference is expected with the Dext connector for Claude. Access through the connector follows each user's existing permissions in Dext, the bookkeeping automation platform. Users only see the practices and clients they can already see in the Dext app. Her answer is therefore limited to her own clients, and the partner's answer reflects his wider permissions. She can confirm this by comparing Claude's list with the clients visible to her in the Dext app. The same rule governs portfolio-wide questions, such as those about data health or VAT positions.